**Q: My MCP server would be simpler to run locally. Why do so many people end up hosting theirs remotely anyway?**

Usually because of auth. The auth reference in the `build-mcp-server` skill, part of the mcp-server-dev plugin in Anthropic's claude-plugins-official GitHub repository, names auth as the reason most people end up needing a remote MCP (Model Context Protocol) server even when a local one would be simpler. Its explanation is that three parts of OAuth work cleanly when there is a real hosted endpoint to redirect back to: the redirects, the storage of tokens, and the refreshing of tokens. A remote server supplies that endpoint.